**Who executes tools during MCP sampling?**

When a Model Context Protocol (MCP) sampling response comes back with tool calls, running those tools is the server's job. After executing them, the server feeds the results back through a further `sampling/createMessage` request. A server author who passes tools to sampling therefore has to write this cycle. It is the server-side tool loop required by SEP-1577, "Sampling With Tools" (created 2025-09-30), a finalized proposal that doesn't track protocol changes made afterward.